`claude-for-msft-365-install` is the setup plugin that writes the OpenTelemetry collector keys (`otlp_endpoint`, `otlp_headers`, and `otlp_resource_attributes`) for direct-provider deployments of Claude for M365, meaning Excel, PowerPoint, Word, and Outlook add-ins that authenticate against Amazon Bedrock, Google Cloud Vertex AI, Microsoft Foundry, or a gateway. Administrators can also set the keys by hand, in the manifest's taskpane URL or in the bootstrap endpoint response. When both supply a value, the bootstrap response overrides the manifest parameter.